Refreshing the page hasn't helped. An engineer at a pet supply wholesaler needs the Claude organization behind its product-description generator brought under the company's approval, yet the screens never offer it and show no reason for leaving it out.

On Claude Platform, this is a case for Anthropic support. The setup prompts for Enterprise Frontier Safeguards (EFS), which is in beta, run in the Verification Portal, Anthropic's site for applying to programs. When they don't offer to link a needed organization and don't say why, the company should contact support, as described at https://support.claude.com/en/articles/9015913-how-to-get-support. The gap needs fixing because an organization can't use EFS until it's linked to the company in the portal. The company can't undo a link itself, so the engineer should be sure which organization he means.